**Internal apps read our OAuth metadata to sign in, so I don't want to change it. Is there a way to make Claude Enterprise sign-in work over an MCP tunnel without editing those files?**

Yes: use **Tunnel OAuth configuration**. A connector setting holds the OAuth URLs, while the authorization server's metadata and the MCP server's `/.well-known/oauth-protected-resource` stay untouched.

It's the right method in any of these cases:

- Clients on your own network read either document to sign in, as yours do.
- You can't edit both documents.
- You'd rather keep tunnel hostnames out of them.
- Your authorization server adds its own issuer to the redirect after sign-in, which Keycloak does.

The cost is a new connector, which means that members who are already connected have to connect again.